The content-strategy skill in Anthropic's Small Business plugin, published in the anthropics/knowledge-work-plugins GitHub repository, includes a gotchas reference at `small-business/skills/content-strategy/reference/gotchas.md`. It covers seven pitfalls: confusing correlation with causation, ignoring low-velocity, high-margin products, using seasonal benchmarks that don't fit the business's niche, missing the composite picture of "what's selling," not accounting for inventory constraints, a QuickBooks profile that isn't set up before first use, and PayPal rate-limiting on repeated calls. Each entry explains why the pitfall matters and contrasts a bad response with a good one.